A former programming teacher, now a freelance developer, annotates almost every line she writes out of classroom habit. Before submitting a fix to the Anthropic SDK for Python, she asks herself how many of those explanations the maintainers want to see.

The answer in the CLAUDE.md guide of the anthropics/anthropic-sdk-python repository is short: "Write no comment by default." The guide prefers a clearer name to a comment. When a comment is needed, it is kept to a line or two and states a non-obvious why.

She can go through her patch with those rules in hand. A comment that repeats what a line does is deleted. A comment that explains what a vaguely named variable holds is replaced by a better name for the variable. What remains is the rare note giving a reason that a reader could not see from the code, trimmed to one or two lines.